**Q: Claude Platform on AWS: how do I choose the workspace geo, and which one do Managed Agents sessions get?**

There is nothing to choose, because workspace geo is not configurable on Claude Platform on AWS. Workspace geo is the data residency setting for where data is stored at rest and where endpoint processing, such as image transcoding and code execution, takes place. Claude Managed Agents sessions on this platform run with workspace geo `"us"`.

That limit doesn't extend to the `inference_geo` request parameter. Inference geo is an independent control over where the model runs, and Claude Platform on AWS supports the parameter, with the values `"global"` and `"us"`, on Claude 4.6 and later models.